Adding an image or video to a LinkedIn draft without leaving the conversation is handled through a panel that Claude opens in the chat. A file the user already has in their library appears there, and a new file goes into a drop zone. Either way, it is placed directly on the draft. This is how Taplio describes media handling in its plugin on the Claude marketplace.